**Rescue files before the old release shuts down**

A film-subtitling studio restored its database from a backup last month and lost a few sessions in the process. It also deleted some finished ones. The translated files from those sessions still sit on cluster volumes, and staff have been treating them as an informal archive. The studio runs self-hosted Claude Managed Agents 0.16.0 on Kubernetes and plans to move to 0.20.0.

That archive isn't safe. An upgrade on Kubernetes from 0.16.0 or earlier can permanently delete the `/workspace` volumes of sessions that were deleted or lost in a restore. Both groups of the studio's sessions fit that description.

Copy any needed files out while the old release still runs. The copying therefore belongs in the preparation, before the switch to the new release.